# Timeline of a profile grant refresh in srt on Windows

Anthropic Sandbox Runtime (srt), in its Windows alpha, keeps a read grant that lets sandboxed commands read listed directories of the user's profile. A refresh reruns `grantWindowsProfileRead()` (`srt-win profile grant` on the command line). It unfolds in this order.

**While sessions run.** A session's view of the profile is fixed from start to end, because srt writes, refreshes and removes the grant only when none of the user's sandbox sessions or commands is running. Every session counts, whatever it was given: `initialize()` registers it with `srt-win`. A command wrapped with no session behind it registers itself for its lifetime, which costs one more acquisition of `srt-win`'s lock per command.

**An early attempt.** Granting, `srt-win profile forget` and uninstall write nothing and fail with `profile_grant_blocked_by_session` or `kept_grants_in_use`. Each refusal says, per process, whether it is a session or command, holds a session grant or deny, or runs on a kept write root.

**The run, once sessions are closed.** It takes half a minute to many minutes on a large profile. A session or command that tries to start meanwhile fails with `profile_operation_in_progress` and does not wait it out. The failure is immediate where it asks for the grant's status and comes after about three seconds where it waits for the lock.

**During the run.** A write root kept from an earlier session is forgotten if it is an exclusion (a path shut out of the grant), lies inside one or lies above one, since its inheriting allow would otherwise reach the excluded store. The output and result name these as `forgottenRoots`.

**Afterwards.** New items in directories that are granted child by child are now readable. Anything added later waits for the next refresh.